The Claude for Manufacturing `onboarding` skill assumes that the person answering its setup questions is a quality manager, a supervisor, an estimator or a plant manager, and not an IT admin. It instructs Claude to phrase questions in that person's language, to ask one question at a time, and to treat "I'd have to ask" as a complete answer rather than something to push past.